**Decision Guide: Choosing a Firetiger Command in Claude Code**

The Firetiger plugin gives Claude Code six slash commands for observability, the work of watching and diagnosing a running application through its telemetry (traces, logs and metrics). Its marketplace listing describes them as covering the lifecycle from setup and instrumentation to active monitoring and incident investigation. The full set is `/firetiger:setup`, `/firetiger:instrument`, `/firetiger:create-agent`, `/firetiger:monitor-deploy`, `/firetiger:query` and `/firetiger:investigate`. The questions below cover three of them, each suited to a different moment.

**Does a project still need OpenTelemetry instrumentation?**
Choose `/firetiger:instrument`, and check the project's language first. The command targets Node.js, Python, Go or Rust projects. It adds the instrumentation from templates specific to the framework in use, and credential management is automatic.

**Is a deployment going out whose health should be watched?**
Choose `/firetiger:monitor-deploy`. Deployment tracking works by commenting @firetiger on the pull request. Monitoring of health spans 10 minutes to 72 hours after the deploy, and the agent posts the issues it finds on the pull request itself.

**Has something already gone wrong?**
Choose `/firetiger:investigate`. It opens a structured diagnosis session for tracking a problem down systematically. The listing names three kinds of problem for it: error spikes, latency regressions (responses becoming slower than they were), and missing data.

**Where do the other three fit?**
As their names indicate, `/firetiger:setup` handles onboarding, `/firetiger:create-agent` creates monitoring agents, and `/firetiger:query` retrieves telemetry.